Noor's agency opened a separate workspace for a new client project. The account behind her deployment pipeline has to become a member of it, and she first wants to know which workspaces it already belongs to. Her automation is in Go.

The Anthropic Go SDK handles a service account's workspace memberships through `client.Organization.ServiceAccounts.Workspaces`. `List` calls GET /v1/organizations/service_accounts/{service_account_id}/workspaces with an `anthropic.OrganizationServiceAccountWorkspaceListParams` query and returns `*pagination.PageCursor[anthropic.ServiceAccountWorkspaceMember]`. `Add` calls POST on that path with an `anthropic.OrganizationServiceAccountWorkspaceAddParams` body and returns a single `*anthropic.ServiceAccountWorkspaceMember`. Both take the service account ID as their string argument.

```go
page, err := client.Organization.ServiceAccounts.Workspaces.List(ctx, serviceAccountID,
	anthropic.OrganizationServiceAccountWorkspaceListParams{})
if err != nil {
	return err
}
// body is an anthropic.OrganizationServiceAccountWorkspaceAddParams
member, err := client.Organization.ServiceAccounts.Workspaces.Add(ctx, serviceAccountID, body)
```